**Q: Claude's new Plugins page, paid plans only?**

No. Anthropic lists the Plugins page in Claude as available on four plans: Free, Pro, Max, and Ultra. The Free plan is included alongside the other three, so a paid subscription is not required to get the page. The Plugins page is the single place in Claude that replaced the separate Skills, Connectors, and Plugins tabs, and the Claude changelog describes that replacement as applying to those same four plans. Someone on Free and someone on Ultra both have the page available.